**Troubleshooting Claude Code after an organization rollout**

**Symptom: you aren't sure organization policy applies on a machine.**
Managed settings are the policy an administrator delivers, and they take precedence over a developer's local configuration. Ask the developer to start Claude Code in a terminal and run:

```
/status
```

On the **Status** tab, find the list of setting sources and look for `Enterprise managed settings`.

**Symptom: the developer is signed in with the wrong account.**
Switch accounts by signing out and back in:

```
/logout
/login
```

**Symptom: the enterprise auth option doesn't appear at login.**
Update Claude Code:

```
claude update
```

Restart the terminal once the update finishes. Switching accounts, updating, and restarting the terminal are the most common fixes for login issues.

**Symptom: "You haven't been added to your organization yet."**
This message calls for an administrator. Two things need confirming. First, the developer must have been added in the way the organization's provisioning mode requires. Second, a seat must be available for that person. SSO, SCIM provisioning, and seat assignment are configured at the Claude account level, so that is where the administrator makes these checks.